Connectors, which link Claude to outside tools, databases and applications, also give users a way to view more files. Anthropic's Claude product overview page first lists the file types that Claude understands directly, such as documents, spreadsheets, presentations, images, notebooks and code. It then adds: "You can also use Connectors to view additional files."